**Q: A colleague sets every Claude Managed Agents environment to `unrestricted` "to avoid headaches." Is there a case where that's the right call?**

There is one: the agent must reach hosts that you can't list in advance. For every other job, prefer `limited` networking and allow only what the work requires. That means `allow_package_managers: true` for package installs, `allow_mcp_servers: true` for declared MCP servers, and `allowed_hosts` for the specific hosts you can name.

A useful test is to try writing down the hosts the job touches. If you can finish the list, `limited` fits. Whichever mode you pick, set networking explicitly in the environment config rather than relying on the API default.